# The example-command skill in Claude Code's example plugin

Anthropic's GitHub repository `anthropics/claude-plugins-official` contains a plugin called example-plugin, which demonstrates the ways Claude Code can be extended. One of its files is `plugins/example-plugin/skills/example-command/SKILL.md`. This file is an example of a user-invoked skill, meaning a skill that a person starts by typing a slash command. It shows two things: the options available in a skill's frontmatter (the YAML block at the top of the file) and the `skills/<name>/SKILL.md` layout for slash commands.

The skill describes its own relation to the older way of defining such a command. It states that it is functionally identical to the legacy `commands/example-command.md` format: "both are loaded the same way; only the file layout differs."

A reference list inside the file names five frontmatter fields that skills in this layout support:

- `name`
- `description`
- `argument-hint`
- `allowed-tools`
- `model`

The example's own frontmatter sets the first four and leaves `model` out.

To run the skill, a user types its name after a slash and adds arguments. The file gives two usage examples, one with a single argument and one with two:

```
/example-command my-argument
/example-command arg1 arg2
```